Educators who want to understand how AI changes what they teach, how they teach it, and how they assess students can find that analysis in Claude Academy. The course on teaching AI Fluency treats curriculum, pedagogy, and assessment as areas that AI affects differently from one discipline to another, and the lesson covering this topic is titled "AI's impact and your discipline".